Cache diagnostics works with every Claude model, and the way to reach it is the Messages API. Two platforms offer it: the Claude API and Claude Models on Google Cloud (Anthropic managed). The feature compares a request with an earlier one, identified by `diagnostics.previous_message_id`, and reports whether the model, system prompt, tools or message history diverged. Managed Agents is the exception to note when planning an integration, because cache diagnostics is not available there.